Creating, updating, deleting and getting Postman collections from Claude is covered by five tools. Four carry a singular name: `createCollection`, `updateCollection`, `deleteCollection` and `getCollection`. The fifth, `getAllCollections`, is named for retrieving all collections. These five collection tools belong to the Postman connector, which is listed in the Claude marketplace and built around Postman's MCP server.